Hana, a platform owner at a retailer, requests a summer summary running from June 1 through August 2026. The columns for company-managed versus personal tool logins come back empty, although she has seen values for individual days in July.

Her start date is the cause. The beta Get Connector Usage endpoint's rollup mode, enabled by `starting_date` and `ending_date`, computes `managed_auth_distinct_user_count` and `individual_auth_distinct_user_count` exactly over the window, as distinct users with at least one qualifying day. It does so only when the whole window starts on or after 2026-07-01. A range that starts earlier reports every managed-auth field as null and never gives a partial-window value.

```bash
curl "https://api.anthropic.com/v1/organizations/analytics/connectors?starting_date=2026-07-01&ending_date=2026-09-01" \
    -H "Authorization: Bearer $ANTHROPIC_API_KEY"
```

The usual null conditions still apply across the window, such as managed-auth reporting not being enabled. The endpoint requires a Claude Enterprise plan and the `read:analytics` scope.